A product manager at an invoicing startup wants customers to find the company's Model Context Protocol (MCP) server, but the code is proprietary. He assumes a public listing would force the company to publish its source.

It would not. The MCP Registry, the official metadata repository for public MCP servers (currently in preview), supports open-source and closed-source servers alike. Eligibility depends on public availability, and meeting either of two conditions is enough. One is that the installation method is publicly available, such as an npm package or a Docker image on a public registry. The other is that the server itself is publicly accessible, such as a remote server that is not restricted to private networks. The startup runs its server as a remote service reachable from the public internet, so it can publish the server's metadata.